Cutting a Zoom Probe SDK network diagnostic short does not mean losing its results, because awaiting `prober.stopToDiagnose()` gives back a partial result. In the example from the Zoom plugin in Anthropic's knowledge-work-plugins repository, `prober.cleanup()` is called only after that partial result has been stored, and the stored value is then returned:

```javascript
const partial = await prober.stopToDiagnose();
prober.cleanup();
return partial;
```

These three lines form the body of an exported async function in the Comprehensive Network Diagnostic Pattern example, called `stopEarlyAndCollect()`.